**Checklist: selected items flagged mandatory or critical in initiating-coverage Task 5**

Task 5 (Report Assembly) of the initiating-coverage skill, found in the equity-research plugin of Anthropic's financial-services repository, flags certain parts of the Word report as mandatory or critical. A reviewer can check these four against the draft that Claude produces.

**Are both revenue charts present with their tables?** The files `chart_03_revenue_by_product.png` and `chart_04_revenue_by_geography.png` are mandatory. The Revenue Model tab of the Excel model supplies a Revenue by Product table of 20-30 rows (historical years, projected years, % of Total, year-over-year growth) and a Revenue by Geography table of 15-20 rows (regions across historical and projected years).

**Are the Projection Assumptions long and specific enough?** This critical new writing totals 2,000-3,000 words of quantified assumptions, informed by the Scenarios and Revenue Model tabs. Count 8-12 points for each major product and 6-8 for each major region, and look for margin, operating expense, capital expenditure and working capital assumptions.

**Does the Comparable Companies table carry its statistics?** Claude is told to verify that this critical table includes five summary rows: Maximum, 75th Percentile, Median, 25th Percentile and Minimum. It lists the target company and 5-10 peers by Ticker, Market Cap, EV/Revenue (LTM and NTM), EV/EBITDA (LTM and NTM), P/E (NTM), Revenue Growth and EBITDA Margin, where EV is enterprise value and LTM and NTM are the last and next twelve months.

**Is the football field chart in the valuation summary?** The file `chart_32_valuation_football_field.png` is mandatory. Its companion table shows Method, Low Case, Base Case, High Case, Weight and Weighted Value for DCF (discounted cash flow), Comps (comparable companies) and Precedent Transactions if applicable.